**Late result fails after I trimmed the conversation**

*To keep requests small, we discard old turns and everything before the `compaction` block. Since then, results from slow async tools sometimes fail with "unexpected `tool_use_id` found in `tool_result` blocks". Are the two related?*

They can be. Trimming history, or dropping messages ahead of a `compaction` block, can remove the async call from `messages`. A late result, one that follows an earlier result for that call, then matches no async call, and the Claude Messages API returns this 400 error.

Restore the missing messages from your own copy, including both the call and its results. Without a copy, drop every result of that call. Claude won't receive the dropped output, but a later tool call can return it.